An event-ticketing assistant in Python has a tool that books seats. To log the conversation, the developer fetches the tool results after every turn, treating the call as a harmless read. A code reviewer asks what happens when a turn is cut off with `stop_reason` equal to `max_tokens` in the middle of a booking request.

The reviewer has found a real hazard. In the beta tool runner of the Claude API's Python SDK (`client.beta.messages.tool_runner(...)`, streaming with `stream=True`), `runner.generate_tool_call_response()` executes the tools. The field `stop_reason` reports why a turn ended. On any value other than `tool_use` or `pause_turn`, the loop stops right there and never makes that call for the turn.

```python
message = stream.get_final_message()
history.append({"role": "assistant", "content": message.content})
if message.stop_reason not in ("tool_use", "pause_turn"):
    break
tool_turn = runner.generate_tool_call_response()
```

With the check placed first, the booking function does not run for the cut-off turn.